Every Monday, a veterinary clinic's appointment tool spins up a fresh agent from a shell script, and the next line of the script needs that agent's ID. The engineer has been cleaning the value with `sed` to get rid of the quotation marks around it.

The `ant` CLI, the command-line tool for the Claude API, can hand back the bare value. `--transform` selects a field from the response with a GJSON path, and `--raw-output` prints a string result without JSON quotes. Together they produce text ready for a shell variable:

```bash
AGENT_ID=$(ant beta:agents create \
  --name "My Agent" \
  --model '{id: claude-opus-5-6}' \
  --transform id --raw-output)
```

Agents are a beta resource, hence the `beta:` prefix. If the path matches nothing in the response body, the command exits with code 1, but the agent has still been created.